Why does turning on video show nothing from the other person? A student writing her first C++ client for an online tutoring project called `startVideo()` and expected the tutor's picture to arrive. The Zoom plugin's Video SDK for Linux architecture guide, in the anthropics/knowledge-work-plugins repository, explains the mix-up by separating two kinds of component in the Zoom Video SDK.

Helpers control your own streams. Calling `videoHelper->startVideo()` starts your own camera. Pipes receive other users' streams. Calling `user->GetVideoPipe()->subscribe()` receives that user's video. The student's call used a helper, so it started her camera only. To see the tutor, she takes the tutor's `IZoomVideoSDKUser` object, for example from the `onUserJoin` callback, and subscribes to its pipe:

```cpp
IZoomVideoSDKRawDataPipe* pipe = user->GetVideoPipe();
pipe->subscribe(ZoomVideoSDKResolution_720P, videoDelegate);
```

Here `videoDelegate` is the object that receives the tutor's frames.